A team building a chat tool on the Claude API may want nine waits out of ten to stay below ten seconds. Stated that way, the goal already says what to measure and which percentile counts, so the first experiments should be the changes that shift that measure. A handful of timed tasks may be too few to reveal the 90th percentile, so the size of the data is checked before anyone says yes or no. Goals of this kind are latency targets, written for example as "p90 under 10 s".